# The Get Connector endpoint of the Connectors API

In the Claude API, a Connector is a remote MCP server that an organization has added. The Connectors API lets an organization look at these records, and its Get Connector endpoint fetches a single one by ID:

```
GET /v1/organizations/connectors/{connector_id}
```

The only path parameter, `connector_id`, is a string. Connector IDs carry the prefix `mcpsrv_`, so a valid value begins with those characters.

## Who can use it

The Connectors API is a beta feature that serves Claude Enterprise organizations only. Two groups are excluded: Claude Platform (Claude Console) organizations, and organizations that have HIPAA readiness enabled. Each call has to carry the header `anthropic-beta: ce-connectors-2026-09-16`.

## What comes back

A successful call returns a `BetaConnector` object, whose `type` is `"connector"`. The example 200 response has thirteen top-level fields, which can be grouped by what they describe:

- Identity and address: `id`, `type`, `name` and `url`.
- History: `created_at`, `created_by`, `updated_at` and `updated_by`.
- Origin: `installation_source` and `directory_connector`.
- State and controls: `enabled`, `managed_auth` and `tool_policies`.

The `tool_policies` field is an array. Each entry pairs a `tool_name` with a `max_permission`, and `"allow"` is one value that `max_permission` takes:

```json
"tool_policies": [
  {
    "max_permission": "allow",
    "tool_name": "tool_name"
  }
]
```

Get Connector is the right call when an administrator already holds a specific `mcpsrv_` ID and wants the organization's record of that one remote MCP server.